**Q: Out of curiosity, what hidden instructions does Claude receive when my API request includes the computer use tool? And where does my own prompt fit?**

The Claude API generates a system prompt specific to computer use. It resembles the one used for ordinary tool use, but its opening differs:

> You have access to a set of functions you can use to answer the user's question. This includes access to a sandboxed computing environment. You do NOT currently have the ability to inspect files or interact with external resources, except by invoking the below functions.

Your own text survives. Whatever you pass in the `system` parameter is respected and used to build the combined system prompt, the same way it works with regular tool use.